**I've been gluing Claude's streamed events back together by hand in my async Python CLI, and the code is ugly. Doesn't the library do this?**

It does. `client.messages.stream(...)` in the Anthropic Python SDK is a streaming helper used as a context manager. It provides accumulation, SDK-specific events, the accumulated text and the final message. Iterate `stream.text_stream` for text as it arrives, then await `stream.get_final_message()` for the finished message, which `to_json()` makes printable:

```python
import asyncio
from anthropic import AsyncAnthropic

client = AsyncAnthropic()


async def main() -> None:
    async with client.messages.stream(
        max_tokens=1024,
        messages=[{"role": "user", "content": "Write a haiku about rain."}],
        model="claude-opus-5-6",
    ) as stream:
        async for text in stream.text_stream:
            print(text, end="", flush=True)
        print()

        message = await stream.get_final_message()
        print(message.to_json())


asyncio.run(main())
```